# Troubleshooting the Summary-Indexed RAG Pipeline

These entries apply to the Python pipeline in the Claude Cookbook guide to Retrieval Augmented Generation (RAG), published July 2, 2024. Its `SummaryIndexedVectorDB` class stores Voyage AI embeddings of document chunks, each combined with a summary written by Claude.

**The embedding client has no key.** Embeddings need a Voyage AI key, which is separate from the Anthropic key. The constructor falls back to the `VOYAGE_API_KEY` environment variable when `api_key` is not passed:

```python
def __init__(self, name, api_key=None):
    if api_key is None:
        api_key = os.getenv("VOYAGE_API_KEY")
    self.client = voyageai.Client(api_key=api_key)
```

Set that variable or pass `api_key` explicitly.

**New summaries do not show up in search.** The database persists as a pickle file at `./data/{name}/summary_indexed_vector_db.pkl` so that later sessions load quickly. When that file exists, `load_data` prints "Loading vector database from disk." and does not embed the data file again. Remove the file or choose another `name` to rebuild.

**A repeated query makes no embedding call.** This is expected. The `query_cache` attribute keeps query embeddings to make repeated queries more efficient, and it is saved in the same pickle file.

**Summaries open with an introductory phrase.** Check that the summarization prompt sent to `claude-haiku-5-5` still prohibits all preamble, naming "here is the summary" and "the summary is as follows" as examples and telling Claude to get straight into a concise summary.

**The evaluation is slow or hits rate limits.** In the end-to-end evaluation, a Claude judge compares every Generated Answer with a Correct Answer and returns an `<explanation>` and an `<is_correct>` verdict of true or false. The recorded 100-question Basic RAG run, judged by Claude 3.5 Sonnet, took about 8 minutes 45 seconds. Full runs can meet rate limits depending on usage tier, and the full end-to-end evaluation can be skipped to conserve tokens.